**`/web-setup` warning about the `workflow` scope**

The `/web-setup` command in Claude Code gained a new warning in version 2.1.248, released August 27, 2026. It appeared when the GitHub CLI token did not include the `workflow` scope. The warning existed because pushes to very large repositories can be rejected when the token is missing that scope.